**Which part of the Access Transparency log shows what an event actually said, rather than a digest of it?**

The entry bundles do. In the transparency log, a beta feature read through Anthropic's Compliance API, `GET /v1/compliance/transparency_log/tile/entries/{index}` returns the leaf entries themselves. They hold event plaintext: the canonical bytes of each `anthropic_access` or `cmek_preserve` event that was appended to your organization's log. Hash tiles hold only SHA-256 hashes.

That plaintext explains the access rule. Because the log exposes event content, every transparency log endpoint requires the Activity Feed's scope, including the ones that return only hashes or proofs. Use the same key and scope that you use for `GET /v1/compliance/activities`.